`undo_change` is the rollback tool in Toffu, a marketing plugin listed on the Claude marketplace. It reverts a change that has already been applied, and it works only within 24 hours. In Toffu's workflow, a change is first stored by a `propose_*` tool, then run by an apply tool such as `apply_change`; `undo_change` acts on the result of that second step.